`storage.googleapis.com` can be allowed without a credential in Claude Tag when Claude doesn't need its Google Cloud connection, set up under federated agent access, for Cloud Storage. List only the other Google hosts that Claude needs in the connection's **Allowed hosts**, and allow `storage.googleapis.com` with no credential attached. Claude can then download Go modules and signed URLs from that host.